**How to read a `model_binding_mismatch` entry**

A `model_binding_mismatch` entry in a Claude API response means the conversation is now on a model that cannot read a thinking block produced earlier. Under preserved thinking, each block's `signature` records the model that produced it, and a model check decides readability. These entries are expected, are unbilled, and have not caused a 400 in any test to date. They do not point to a harness bug, though the reasoning in those blocks is lost.